Cell warming and cold annotation are the two ways to handle prompt caching in a Claude model × effort cost walk. Cells (each one model at one effort level) cannot be counted on to share cache, because the cache is per-model and top-level effort shapes the rendered prompt. Warming each cell addresses the problem at measurement time. Leaving cells unwarmed yields cache-cold readings, which exceed production cost by the cache rate and should be annotated as cold.